Consider a helper function that tidies conversation history, rewriting text in each block before the next Claude API request goes out. Run on Claude's most recent reply after a tool call, it can break the conversation. The request comes back as a 400 `invalid_request_error` whose message includes "blocks in the latest assistant message cannot be modified". What triggered it is the edit to that reply's `thinking` or `redacted_thinking` blocks. Exempt the message from the helper and pass it along whole.